**After verification passes, do I still deserialize the payload?**

*New to the Claude Rust SDK, so forgive me if this is obvious. My plan for Managed Agents webhooks was two steps: verify the delivery, then parse the JSON into something I can use. Is step two on me?*

No, a single call does both jobs. When the delivery's signature and timestamp check out, `verify` returns the parsed webhook event:

```rust
let event = client.beta().webhooks().verify(&body, &headers)?;
// `event` is the parsed Managed Agents webhook event
```

Give it the raw request body and the request headers, then work with the value that comes back. The method belongs to the beta Managed Agents surface of the Rust SDK, so you reach it through `client.beta()`.